**Simplest VNC server setup for the Computer Toolset Quickstart?**

TigerVNC's `Xvnc`. Anthropic's Computer Toolset Quickstart, in anthropics/claude-quickstarts, needs a VNC server with no password on a screen no larger than 1920×1200. `Xvnc` is a single process that needs nothing else, and it installs with `apt install tigervnc-standalone-server`. Start it and open a terminal on its display like this:

```bash
Xvnc :1 -geometry 1280x800 -depth 24 -SecurityTypes None -localhost -rfbport 5900 &
DISPLAY=:1 xterm -geometry 160x50 &
```

By default `Xvnc` asks for a password, and `-SecurityTypes None` turns that off. Since the server is then open without a password, `-localhost` keeps it on the local machine. The 1280×800 geometry fits within the size limit.